**Q: I'm new to git config. Claude Code refused my cloud upload with "Not uploading this working tree: core.ignoreCase ... is set in" some file. What do I change?**

Move the `core.ignoreCase` line into your repository's `.git/config`, or directly into your `~/.gitconfig`, then retry. That setting decides whether `.gitattributes` patterns match file names regardless of letter case, and the upload can't follow it where it is currently set.

The refusal, which appears for cloud sessions that upload your local repository and for ultrareviews of a branch, names the setting and where it is set. Its final sentence gives the fix for your case. The same refusal appears for `core.attributesFile` and `attr.tree`, and each has its own fix, so apply whatever that last sentence says.